With your client tool's output in hand and a server tool call still deferred, one more Claude API request finishes the job. In Python, first confirm `response.stop_reason == "tool_use" and tool_results`, where `tool_results` lists your `tool_result` blocks. Then append the first response and those results to the original `messages`, and leave `tools` exactly as in the first request:

```python
client.messages.create(model="claude-opus-5-6", max_tokens=4096, tools=tools, messages=[*messages, {"role": "assistant", "content": response.content}, {"role": "user", "content": tool_results}])
```

The method that resumes the turn is the same `client.messages.create` that started it.